Deciding between giving up and trying again after a Compliance API server error takes one look at the response headers. Some 500s are temporary and deserve retries with exponential backoff, beginning at 1 second and doubling until the delay reaches 60 seconds. Others are deterministic, and repeating the call produces the same failure every time. The deterministic ones announce themselves with `x-should-retry: false`; if that header is missing from the 500, treat the error as transient.